A weather bot that must always call its lookup function can work against one Claude model and fail with a 400 error against another, when both are reached through Anthropic's OpenAI SDK compatibility layer. Some models reject forced tool calls, whether the request names the function or says `"required"`. The field responsible is `tool_choice`, and changing it to `"auto"` is the remedy on those models. Any `parallel_tool_calls` setting can remain, as it has full support.